A logistics company runs a nightly route-summary job in a Kubernetes cluster, and its test pipeline runs on GitHub Actions. Both call Claude, and the developer is tired of pasting a long-lived secret into each place and remembering to replace it.

Workload Identity Federation (WIF) fits this setup. It lets code in CI, on a server, or in a cluster call the Claude API with short-lived tokens, so no key has to be created, copied, or rotated.

WIF has one prerequisite, an identity provider. That is a service that hands the workload a signed token stating what the workload is, and many platforms call it an OIDC token. GitHub Actions and Kubernetes both issue such tokens, as do AWS and Google Cloud. With WIF, each job acts as a service account, a named identity in the Claude Console organization that isn't a person, and its access covers one workspace.